**Q: What does a `session_history` entry from bar-prep-questions look like? And where does it go with no study plan file?**

The bar-prep-questions skill in the law-student plugin of Anthropic's claude-for-legal repository appends session results to `study-plan.yaml` in this shape:

```yaml
session_history:
  - date: 2026-05-08
    subject: Evidence
    type: bar-prep-mbe
    n_questions: 10
    score: 6
    weak_subtopics: [hearsay-exceptions, character-evidence]
    jurisdiction_mode: mixed  # or ube / state-specific
```

Each entry has seven fields: `date`, `subject`, `type`, `n_questions`, `score`, `weak_subtopics` and `jurisdiction_mode`. The last one takes `mixed`, `ube` or `state-specific`.

If no `study-plan.yaml` exists, the skill writes the history to `~/.claude/plugins/config/claude-for-legal/law-student/session-history.yaml` instead, so that future sessions can still be weighted appropriately.